A developer has a table of records and wants Claude to group them by category and sum each group. Copying the rows into the prompt is the wrong route for this kind of calculation on Claude Platform. The data should stay in a file that the model queries by running code. Two features make that possible: the Files API, which handles the upload, and code execution, which Claude uses to compute the answer.